Our World in Data is a plugin listed in the Claude marketplace at claude.com/marketplace/plugins/our-world-in-data. According to its listing, it supplies agent skills for working with Our World in Data and covers four kinds of work. It searches published charts, explorers and articles. It fetches the data and metadata behind them. It also embeds charts, and it cites the original sources.